`rbac_role_permission` is the Admin API object type for one permission of a Claude Enterprise custom role. It pairs a `resource`, the thing the permission applies to, with an `action`, what it grants there. The resource can be the organization's product features, a connector tool, a connector OAuth scope, one connector, or every connector. This row grants `use` of a single connector tool:

```json
{
  "type": "rbac_role_permission",
  "resource": {
    "type": "connector_tool",
    "connector_id": "mcpsrv_01WxYzAbCdEfGhIjKlMnOp",
    "tool_name": "search_tickets"
  },
  "action": "use"
}
```